**`output_config.effort` on models with thinking always on**

In the Claude API, `output_config.effort` sets the effort level, and it is the setting to lower when cost or latency needs to drop on a Claude model whose thinking is always on. Such a model rejects `thinking: {"type": "disabled"}`, but effort `low` minimizes its thinking:

```json
{"output_config": {"effort": "low"}}
```

Hiding the thinking text is a separate goal, and it needs no effort change, because always-on models leave that text out by default.